**Q: Anthropic Python SDK, beta `tool_runner`. How do I get the conversation out of a runner so I can continue a paused turn?**

Use `runner.set_messages_params()` with a callback that copies the parameters into a dict and returns them unchanged. That is how the Claude Cookbook zoom-tool recipe (November 22, 2025) reads the runner's current transcript after the server pauses a long turn with `stop_reason == "pause_turn"`:

```python
final = runner.until_done()

snapshot = {}
runner.set_messages_params(lambda params, _out=snapshot: (_out.update(params), params)[1])
messages = [*snapshot["messages"], {"role": "assistant", "content": final.content}]
```

The lambda builds a two-item tuple. Its first item updates `snapshot` as a side effect, and `[1]` hands the original `params` back to the runner. Afterward `snapshot["messages"]` holds the transcript, and the last line adds the paused assistant message to it. Pass the new `messages` list to a fresh `client.beta.messages.tool_runner(...)` call to continue where the turn left off.